The Remember plugin installs two hooks in Claude Code, `SessionStart` and `PostToolUse`. Both run automatically in the background. Because saving and restoring sessions is done through these hooks, the plugin works by itself once it has been installed, and its marketplace listing states that no manual intervention is needed for sessions to be saved and restored.